**`agenttoolset.BetaAgentToolset20260401(env)`: input and output**

`agenttoolset.BetaAgentToolset20260401(env)` is the Go SDK call that returns the standard agent toolset for self-hosted workers in Claude Managed Agents (beta). It takes an `AgentToolContext`, the execution context for tool calls, and gives back implementations of `bash`, `read`, `write`, `edit`, `glob` and `grep`. TypeScript has the same function as `betaAgentToolset20260401(ctx)`, and Python has it in this form, where `env` is the context:

```python
tools = beta_agent_toolset_20260401(env)
```